**Device-code sign-in appears although an identity provider was configured**

If Claude Desktop uses the device-code sign-in for a bootstrap server (the organization's HTTPS configuration endpoint) after an administrator entered OpenID Connect settings in an MDM profile, check how those settings were entered. The app gives no warning when the attributes are supplied as individual dotted entries like `bootstrapOidc.clientId`; it simply falls back to the device code. The fix is to put all attributes together into a single JSON string and assign that string to the `bootstrapOidc` key in the profile.